**Q: I'm new to multi-agent design. Is there a basic way to sort all the different architectures people talk about?**

Anthropic's guide "Building Effective AI Agents," in its chapter on common architecture patterns, sorts multi-agent systems under two fundamental coordination concepts: centralized architectures and decentralized architectures. In a centralized design, a central supervisor delegates tasks to specialized agents. In a decentralized design, autonomous agents communicate directly with one another and coordinate among themselves. The guide says each of the two addresses different coordination challenges and different use cases. When you meet a new pattern name, a useful first step is to ask which of these two families it belongs to.